Ingrid supports a team whose laptops run an old Claude Code build. One developer reports that after many screenshots, every single message fails. Another says the error keeps blaming attachments although he only pasted text.

Both match behavior of earlier versions. Before v2.1.212, conversations with enough accumulated images failed on every turn with:

```text
Request too large (max 32MB). Double press esc to go back and try with a smaller file.
```

Before v2.1.229, Claude Code showed the attachment advice for every too-large rejection, even when compacting couldn't help. Ingrid checks each developer's version against those two numbers. In current versions, when the request goes straight to the Claude API and the API rejects it, Claude Code measures the conversation and either retries with images and documents stripped or says `compacting cannot make it fit`.